Growers in a farming co-op rely on an agent that digests seed-trial reports. It delegates only to copies of itself, and the developer wants an inexpensive helper for the file reading while keeping full-strength copies available.

In Claude Managed Agents (beta), the helper is a second agent on a smaller current-generation model, with a narrow `system` prompt and just the tools its job requires. Its ID joins `{"type": "self"}` in the coordinator's roster. Using the Python SDK:

```python
worker = client.beta.agents.create(
    name="Trial reader",
    model="claude-haiku-5-5",
    system="Answer exactly the question you are given. Report concise findings with a file path for every claim.",
    tools=[{"type": "agent_toolset_20260401",
            "default_config": {"enabled": False, "permission_policy": {"type": "auto"}},
            "configs": [{"name": n, "enabled": True} for n in ("read", "glob", "grep")]}],
)

lead = client.beta.agents.create(
    name="Trial lead",
    model="claude-opus-5-6",
    system="Delegate each reading-heavy question to Trial reader. When there are more questions than a few spawns can cover, start a workflow run that gives each to Trial reader. Keep verification and synthesis for yourself.",
    multiagent={"type": "multiagent_20261001",
                "subagents": {"type": "enabled", "predefined_agents": [worker.id, {"type": "self"}],
                              "inline_agents": {"type": "disabled"}},
                "workflows": {"type": "enabled", "predefined_agents": [worker.id],
                              "inline_agents": {"type": "disabled"}}},
)
```

The worker is created first because the lead's roster needs `worker.id`.